**`desktopHome` breaking change in Claude Desktop v4.4212.0**

`desktopHome` changed in a breaking way in Claude Desktop v4.4212.0 (2026-10-29). At launches after 12:00 PM PT (20:00 UTC) on November 10, 2026, an unset key reads as `standard` in that version, so Unified Claude opens with Cowork on, even where `coworkTabEnabled` is `false`. Version 4.29 had treated an unset key this way only where Cowork was on. Under `standard`, the keys `chatTabEnabled` and `chatAdvancedFileAnalysisEnabled` have no effect.